**There's a file in `/mnt/session/uploads/` named with an ID and not `sales.csv`. Bug?**

That's the default placement. In Claude Managed Agents (beta), `mount_path` sets where an uploaded file goes in the session sandbox, and it's optional. Leave it out, and the file is placed at `/mnt/session/uploads/<file_id>`. A Python SDK resource entry like this one produces that result:

```python
{"type": "file", "file_id": file.id}
```

Adding `"mount_path": "/sales.csv"` to the entry puts the file at `/mnt/session/uploads/sales.csv`. If you keep omitting the parameter, make sure the uploaded file has a descriptive name so the agent can identify it.